When one math lesson is split into below, at and above grade-level versions, each group enters the mathematics through a different form. Below-level students handle a manipulative or physical model before moving to a diagram or visual model. At-level students start from that visual form and proceed to symbols and numbers. Above-level students begin with the symbolic work and reach toward generalization, structural insight or a forward standard. These three paths (Concrete to Representational, Representational to Abstract, Abstract to Connection) are the CRA entry points set by the math reference of `k12-lesson-differentiation`, one of Anthropic's agent skills for K-12 teachers.